Upgrading a Claude retrieval pipeline that uses older Voyage AI models starts with knowing each successor. For reranking, `rerank-2.5` was succeeded by `rerank-3` and `rerank-2.5-lite` by `rerank-3-lite`. For embeddings, the newer counterpart of `voyage-code-3` is `voyage-code-4`, of `voyage-3.5-lite` is `voyage-4-lite`, of `voyage-3.5` is `voyage-4`, and of `voyage-3-large` is `voyage-4-large`. To confirm a model's lifecycle status and recommended replacement, consult MongoDB's documentation page titled "Model deprecations, lifecycle states, and support."